All tiers investigate the same phenomenon "with different supports, not different tasks." The aim is to keep below-level students engaged in doing science, so they are not handed a structured worksheet while At and Above students carry out open-ended investigations. Dropping one of the lesson's dimensions, swapping the investigation for a reading, or making the phenomenon simpler would each shrink the cognitive scope, and none counts as differentiation. That position is stated in Rule R2 of the science reference loaded by the `k12-lesson-differentiation` skill in anthropics/k12-teacher-skills.